**We have a maintenance window coming up. How can I stop my hourly Claude agent from firing while still being able to kick it off myself?**

Pause the deployment. In Claude Managed Agents (beta, header `managed-agents-2026-04-01`), a scheduled deployment starts a session at each cron firing, and pausing suppresses those scheduled triggers from then on. With the Python SDK:

```python
client.beta.deployments.pause(deployment.id)
client.beta.deployments.run(deployment.id)  # manual run, allowed while paused
```

The deployment's `paused_reason` becomes `{"type": "manual"}`. Manual runs remain permitted, so the second call still creates a session. Plan for one thing before the window opens: pausing does not stop sessions that are already running, so a session started by the last firing continues.